**Q: I assumed the images for Claude Managed Agents self-hosted sandboxes were never published, so I'd have to build them myself from the anthropic-cli repo. Is that right? If not, where did they go?**

That assumption is mistaken. Version 0.1.0 of the sandboxes component in `anthropics/anthropic-cli`, dated 2026-11-06, published its artifacts to Google Artifact Registry, Google's hosted store for container images and packages. Four things were published there: the dispatcher image, the sandbox image, the sandbox source image and the Helm chart, which is the package format that Helm installs on Kubernetes. So that release put both the three images and the chart in Google Artifact Registry. The same 0.1.0 release added the chart, dispatcher and sandbox image for running Claude Managed Agents self-hosted sandboxes on Kubernetes.